Claude Tag is Anthropic's way of working with Claude directly in Slack. A user tags Claude in Slack, and Claude gets the task done; Anthropic's product overview sums it up as "Tag Claude and it gets things done." Availability is limited by plan: Claude Tag is offered on Team and Enterprise plans.